Copying a conversation into a background session and starting a forked subagent became separate Claude Code commands in v2.1.212. The subagent behavior went to `/subtask`. The copy, made from an interactive session that carried on running alongside it, took over the name that the subagent behavior had used until then. Turning off agent view, the research-preview manager for background sessions, left that older behavior under its original name, which is `/fork`.